Within 30 days after a user's account with your app closes, or at that user's request, you have to delete data such as the name and email address received through the Sign in with Claude beta, except where law requires you to retain it. Anthropic calls this information Sign-In Data. There is also a duty at the start: a new user must be shown your own terms and a privacy policy covering Sign-In Data, which you maintain, before their account is created. Both obligations come from Section 2 of the Linked Identity Terms.